**Model judges: strengths and weak spots**

A model judge, or LLM grader, is a language model that scores the outputs in an eval of a Claude application, typically against a rubric. It is convenient and its verdicts are usually reasonable. It has two known weaknesses: it can be gamed, and it can fixate on surface features of an output. Because of these, a person should always look at graded examples before the rubric is locked in.